Farah, a QA analyst for a real-estate listing assistant, is writing an acceptance checklist. One item reads "customer record removed from Anthropic," and she wants to know what a passing result looks like on screen.

With the Claude API's Delete User Profile endpoint, `DELETE /v1/user_profiles/{user_profile_id}`, success is a 200 response with a small JSON body such as this:

```json
{
  "id": "uprof_011CZkZCu8hGbp5mYRQgUmz9",
  "type": "user_profile_deleted",
  "user_profile_id": "uprof_011CZkZCu8hGbp5mYRQgUmz9"
}
```

Farah's checklist can verify three things: the status is 200, `type` equals `user_profile_deleted`, and `user_profile_id` matches the profile she asked to delete. The `id` field repeats the same value but is deprecated, so her test should rely on `user_profile_id`.